**Complete beginner question. A teammate wrote "Bundle" and "Bundle target" in the same Claude Tag ticket. Are those two names for one thing?**

They're different objects. A Bundle is a named set of access for Claude, such as connectors, repositories, plugins, credentials, and domains. It can optionally hold instructions for Claude as well. A Bundle target is one attachment of that Bundle to a Slack channel or a Slack workspace, and that attachment lets Claude work with a team's tools in that place.

Say a Bundle called Support tools is attached to your support channel and also to a second channel: that's one Bundle with two Bundle targets. You can manage attachments with the Claude Tag API, which is in beta and limited to Claude Enterprise organizations.